**A pairing conversation about caching in a computer use loop**

Two engineers are tuning an agent that calls Claude with `computer_toolset_20260801` and uses prompt caching, where `cache_control` breakpoints mark positions in the request.

**Priya:** A request gets four breakpoints. Where do ours go?

**Tomás:** The first sits after the system prompt and the tool definitions. Up to three more go on the most recent turns, one per turn, each on that turn's last `tool_result` block. We move those three forward every turn.

**Priya:** Some turns are batch actions, with several tool calls answered together. Could I mark each result?

**Tomás:** That wastes them. Multiple breakpoints in one batch action act as a single breakpoint, and each still uses up one of the four.

**Priya:** My pruning code deletes the oldest screenshot on each turn, so the history stays a constant length.

**Tomás:** Then the cache is invalidated on each turn too. Take out several screenshots in one go. A reasonable default keeps the last three and prunes every 25 turns.

**Priya:** Does the model matter?

**Tomás:** It does. With a model that has preserved thinking, removing a screenshot invalidates all the later thinking blocks already in the history, and sending those blocks can get us a 400 error. There we should use on-demand compaction, which is in beta.

**Priya:** And if compaction isn't available to us?

**Tomás:** We still prune in groups, and we drop the invalidated thinking blocks as well. A model with preserved thinking then carries on without that reasoning, so we should expect that it may spend more output tokens.